Testing a new integration by opening Claude Code, sending one prompt while signed in with a Claude Enterprise account, and listing sessions seconds later may show nothing. That absence does not necessarily mean capture failed. Fresh sessions and their messages usually take up to a few minutes to show up, so the check is worth repeating after a wait. The cause is the short processing delay on the Compliance API's local session endpoints, which serve sessions from users' machines.